Contractors at a robotics firm sit in the broad engineering group and also in a contractors group with tighter Claude Code rules. The Owner, Ingrid, finds that they would receive the looser engineering rules.

The cause is ordering. With group configurations in Claude Code server-managed settings, someone in several groups gets only the highest-ranked configuration, and configurations are never combined. Engineering currently ranks above contractors, so it wins.

Ingrid goes to **Organization settings > Claude Code > Managed settings** on claude.ai and drags the configurations into order, with contractors above engineering. The most restrictive or most specific groups belong at the top. She can then search for a contractor under **Check effective settings** at the bottom of the page to see the result. Group configurations are available on Enterprise plans, though not yet for organizations with HIPAA enabled.